Translating a raw Claude Messages API body into a terminal command involves two spelling changes. Take this JSON:

```json
{"model": "claude-opus-5-6", "max_tokens": 1000, "messages": [{"role": "user", "content": "Hello"}]}
```

The `model` field becomes `--model claude-opus-5-6`. The underscore in `max_tokens` turns into a hyphen, giving `--max-tokens 1000`. The plural `messages` array gives way to `--message '{role: user, content: "Hello"}'`, a single object. These are the flags of `ant messages create`, from the `ant` CLI.